A physiotherapist who runs his own practice likes the idea of having Claude draft LinkedIn posts, but he rereads everything before it carries his name. His question is whether a half-finished draft could appear on his profile while he is busy with appointments.

The Taplio plugin for Claude gives him two paths. Drafts can wait for him in Taplio, or he can ask Claude to schedule them. Taplio's statement on the matter is explicit: "Nothing reaches LinkedIn until you grant Claude permission to schedule or publish."

Drafting and going live are also separate in the plugin's tool list. The tools `create_draft` and `update_draft` are distinct from `schedule_draft` and `publish_draft`. He can ask for drafts in the morning, leave them in Taplio, read them in the evening, and only then grant permission and ask Claude to schedule them.